A Claude Console organization that wants to see how many tokens it consumes, split by model, by workspace or by service tier, can get those numbers programmatically. The legacy Usage and Cost API reports organization-wide token consumption through its usage endpoint, `/v1/organizations/usage_report/messages`. Claude Enterprise organizations cannot call this endpoint. They use an Analytics API key with the Usage and Cost Analytics API (beta) instead.